A session with source identity `anthropic-efs-purge` on a customer-held Enterprise Frontier Safeguards (EFS) S3 bucket cannot open a file, upload one or use the KMS key. That identity belongs to the media-erasure role, to which Anthropic's CloudFormation template gives two abilities. It can enumerate versions with `s3:ListBucketVersions` for the prefixes `media/*` and `safeguards-data/media/*`, and it can permanently remove versions there with `s3:DeleteObjectVersion`. The listing permission is the statement `ListMediaVersions`, and the removal permission is `HardDeleteMediaVersions`.